A range of 0 to 1 shows up on every Claude Messages API citation of a `search_result` that contains a single text block. The 0 is `start_block_index`, the first block included, and the 1 is `end_block_index`, the first position left out. That slice covers the one block completely, so the citation returns its full wording, even if the answer used only part of it. The field that carries exactly the text of the spanned blocks is `cited_text`.